**`-l app.kubernetes.io/component=gateway` in both Helm checks**

The option `-l app.kubernetes.io/component=gateway` selects the pods of a Claude Enterprise MCP tunnel installed with Helm. It appears in the readiness command and again in the command that searches the tunnel client's log for the connection result.

```bash
kubectl -n mcp-tunnel get pods -l app.kubernetes.io/component=gateway
kubectl -n mcp-tunnel logs -l app.kubernetes.io/component=gateway -c tunnel-client --prefix --tail=-1 |
  grep -E "relay authenticated|at capacity"
```

An install with another install name uses that name wherever `mcp-tunnel` is written.